The client in Anthropic's example Python async tool loop for the Claude Messages API is configured to retry a failed request up to 10 times. The SDK's default is 2. The higher number matters because async tools leave slow calls running, answered with `status: "running"`, across several requests, and a short API overload shouldn't end the loop during that time. If the last retry fails too, the loop still ends and its running work is stopped.